**Q: So I added syntax checks to my Claude API prompt evaluation, and my prompt just says "solve this task." What wording should I add if I want better results from those checks?**

Make the prompt specific about the expected output format. Code-based grading, where a program checks Claude's output, looks at Format (only the requested code type, without explanations) and Valid Syntax (the output parses as the intended language). Your instructions should state the format requirement plainly. For a dataset of Python, JSON and regex tasks, add these lines to the prompt:

```
* Respond only with Python, JSON, or a plain Regex
* Do not add any comments or commentary or explanation
```

The first line limits the reply to the three code types, and the second excludes surrounding text.